**Q: In our Claude Enterprise audit logs, I figured `client_platform` would tell me which browser or program someone used. It's often blank. What's it for?**

The `client_platform` column corresponds to mobile platforms, either iOS or Android, so it isn't where browser or program details go. For those, read `user_agent`. That column holds the User Agent header for the event, which contains information about the program used to execute it.

Both columns have the type `str | None` and are filled only if the information is available. An empty value is therefore a normal possibility in either one, and your analysis should allow for entries where one or both are missing.